**Unpause Deployment on Google Cloud (Anthropic managed)**

On Google Cloud (Anthropic managed), the beta Managed Agents endpoint Unpause Deployment lives under `claude.googleapis.com`. The URL path holds the project, the `global` location and the workspace ID, followed by `/invoke/v1/deployments/$DEPLOYMENT_ID/unpause`. Anthropic's example authenticates with a bearer token printed by `gcloud` and sends `Content-Length: 0` along with the version and beta headers:

```bash
curl https://claude.googleapis.com/v1/projects/$ANTHROPIC_GOOGLE_CLOUD_PROJECT/locations/global/workspaces/$ANTHROPIC_GOOGLE_CLOUD_WORKSPACE_ID/invoke/v1/deployments/$DEPLOYMENT_ID/unpause \
    -X POST \
    -H 'Content-Length: 0' \
    -H 'anthropic-version: 2026-10-21' \
    -H 'anthropic-beta: managed-agents-2026-04-01' \
    -H "Authorization: Bearer $(gcloud auth application-default print-access-token)"
```